Suppose Claude Code's `blockReadsOutsideWorkingDirectories` block is on, and you want Claude's file tools to read one outside folder or file without adding it as a working directory. Listing that path as exempt takes it out of the block, and your usual permission rules and mode then govern file-tool reads of it. What a sandboxed command can read is unaffected by the list. The key that holds these exemptions is `permissions.blockReadsExemptPaths`, and it needs Claude Code v2.1.315 or later.